# Worked example: removing a skill on Google Cloud (Anthropic managed)

A developer who reaches Claude through Google Cloud (Anthropic managed) wants to remove the skill `skill_01JAbcdefghijklmnopqrstuvw`. The operation is Delete Skill, from the Claude API's beta reference.

She starts with the ID. It fills the endpoint's one path parameter, the string `skill_id`, which uniquely identifies a skill. Since skill IDs may change in format and length over time, she copies the value whole and does not parse it.

```bash
SKILL_ID=skill_01JAbcdefghijklmnopqrstuvw
```

Next comes the URL. On the Claude API, Claude Platform on AWS, Google Cloud and Microsoft Foundry alike, it ends in `/v1/skills/{skill_id}`, while the base URL and credentials depend on the platform. For Google Cloud, the host is `claude.googleapis.com`, and the path holds her project, the `global` location and her workspace, followed by `invoke`. She authenticates with an access token printed by gcloud:

```bash
curl https://claude.googleapis.com/v1/projects/$ANTHROPIC_GOOGLE_CLOUD_PROJECT/locations/global/workspaces/$ANTHROPIC_GOOGLE_CLOUD_WORKSPACE_ID/invoke/v1/skills/$SKILL_ID \
    -X DELETE \
    -H 'anthropic-version: 2026-10-21' \
    -H "Authorization: Bearer $(gcloud auth application-default print-access-token)"
```

The call returns status 200 with a `BetaDeletedSkill` object:

```json
{
  "id": "skill_01JAbcdefghijklmnopqrstuvw",
  "skill_id": "skill_01JAbcdefghijklmnopqrstuvw",
  "type": "skill_deleted"
}
```

She confirms that `type` reads `skill_deleted` and that the value under both `id` and `skill_id` matches the skill she named in the URL.